A repository can have a monthly spend limit for Code Review in Claude Code, and a review is skipped when too little of that limit remains to cover one more. Spend resets on the first of the month in UTC, and an Owner can raise the limit if waiting isn't wanted. Claude signals this cause in its pull request comment with the words "monthly spend limit for this repository is used up".